**Making an interactive assistant fail sooner**

A support-tools engineer named Hana embeds an agent in an internal chat panel using the TypeScript Agent SDK. During an API problem, staff stare at a spinner because failed requests are attempted again and again. She would prefer an early error.

`CLAUDE_CODE_MAX_RETRIES` sets the maximum number of API retries. Its default is `10`, and it is capped at `15`. The cap is lifted only when `CLAUDE_CODE_RETRY_WATCHDOG` is set on Claude Code v2.1.199 or later.

Every retry receives a fresh `API_TIMEOUT_MS` window, which is the time an attempt may wait for response headers (default `600000` milliseconds). The waits therefore add up, and Hana lowers both values in the `env` option:

```typescript
const result = query({
  prompt: "Summarize this ticket",
  options: {
    env: {
      ...process.env,
      CLAUDE_CODE_MAX_RETRIES: "2",
      API_TIMEOUT_MS: "120000",
    },
  },
});
```